**Exercises with answers: operating a self-hosted Claude Managed Agents server**

**1.** An entry of `agent_identity.wag.authorization_servers`, the list of OAuth authorization servers for workload authorization grants, has `https://mcp.example.com/crm` in `urls`. Does it cover `https://mcp.example.com/crm/v2`, `https://mcp.example.com/crm-test` and `https://mcp.example.com:8443/crm`?

*Only the first.* A prefix matches whole path segments, and scheme, host and port must be the same. A prefix without a path covers every path. The entry's other required field is `issuer`, copied exactly from the authorization server's metadata.

**2.** An operator adds a value to that entry's `allowed_step_up_scopes` for one MCP server's benefit. Who can obtain it?

*Any agent's token can gain it through any MCP server under the entry*, if the authorization server allows it. The MCP server asks for the value, which lies beyond the credential's scope, with an `insufficient_scope` error, and no person approves it. The field has no default.

**3.** `git.allowed_hostnames` lists `git.example.com:8443`, which resolves to a private address. What else is needed?

*Add `git.example.com`, with no port, to `git.private_hostnames` in the settings file.* The setting has no environment variable, and without the entry the server connects only to the host's public addresses.

**4.** Which repositories work: one reached over SSH, one that uses Git LFS, one in a GitLab subgroup, one addressed by its name before a rename?

*None.* SSH and Git LFS are unsupported, URLs have one owner and one repository name, and redirects are refused. The host must also accept the token as the HTTP Basic password for the username `x-access-token`.

**5.** Can `web_tools.blocked_domains` carve exceptions out of `web_tools.allowed_domains`?

*No.* Set one of them. The first lists domains that no agent can read through the web tools, and the second lists the only readable domains, subdomains included.